**I have a CA bundle file ready, but where does it physically go so the tunnel proxy can read it? And which file holds the proxy config?**

That depends on how you deploy the Claude Enterprise MCP tunnel stack.

With Helm, the `mcp-proxy` fields sit under `gateway.config` in `values.yaml`. You get the bundle into the container with `gateway.extraVolumes` and `gateway.extraVolumeMounts`.

With Docker Compose, the fields belong in `config/mcp-proxy.yaml`, and you provide the bundle through a read-only bind mount on the `mcp-proxy` service.

In both cases, set `upstream.tls.ca_file` to the bundle's path so that the proxy can use it to verify `https://` routes.